**Tooling ownership in supplier bids**

Tooling ownership is a required item in the bid structure set out by the bid-comparability reference of Claude for Manufacturing's supplier-quote-request skill. Each bid should state who owns the tooling at the end. According to the reference, the answer matters as much as the price, and it determines whether a second source, meaning another supplier for the same part, is even possible later.